**Q: `event.error` is empty on `workflow_run.status_ended` even though my run failed. Where's the error? And can I log it?**

You're looking one level too high. In Claude Managed Agents dynamic workflows (beta), `workflow_run.status_ended` has no top-level `error` field. The error sits inside `result`, and only when `result.type` is `"error"`. The `result` then has this shape, with the values elided:

```
{"type": "error", "error": {"type": ..., "message": ...}}
```

Results of type `completed` or `stopped` carry no `result.error`, so check `result.type` first.

Logging `result.error.message` is safe. The server writes it as one short sentence, and it contains no content from the run.